Priya is writing a Model Context Protocol (MCP) client for a help-desk tool. Her first draft copies tool arguments straight into request headers by joining strings, and a reviewer asks what happens when someone's input contains a line break.

The draft skips a mandatory step. SEP-2243, the Final MCP proposal on HTTP headers for the Streamable HTTP transport (created 2026-02-04), lets servers mark tool parameters with `x-mcp-header` so that clients mirror them into `Mcp-Param-{Name}` headers. Clients MUST encode each value before it goes into a header, for two reasons: safe transmission and prevention of injection attacks.

Priya therefore adds an encoding function between argument and header. Safe ASCII text passes through unchanged, while unsafe text such as a newline is wrapped as `=?base64?{Base64EncodedValue}?=`. Protocol changes made after the SEP was finalized appear in the current MCP specification, which is authoritative.